Before each Claude request, a dental supply wholesaler's PHP order assistant fetches a routing label from an internal service that is sometimes briefly busy. Today one busy moment fails the whole order, and the developer is about to wrap every call in a hand-written loop.

With the Anthropic PHP SDK, that check can live in middleware, the code that runs around each HTTP request. Middleware sits inside the SDK's retry loop, so it executes once per HTTP attempt rather than once per method call, and again on every retry.

An exception thrown there normally reaches the calling code unchanged. Throwing `Anthropic\Core\Exceptions\RetryableException` is different: the SDK retries the attempt, and when no retries are left it throws that same exception unchanged. The `maxRetries` request option configures retries, and the default is two. One more exception type is special: a PSR-18 `ClientExceptionInterface` surfaces as `APIConnectionException`.